**How can I tell whether Claude Code's first-byte deadline actually kicked in?**

Check the debug log on the developer's machine. Have the developer start Claude Code with debug logging, then search the log for this string:

```
[first-byte] no response headers
```

A match confirms that the deadline fired. That deadline is the one set with `CLAUDE_STREAM_FIRST_BYTE_TIMEOUT_MS`, which limits how long the first attempt of a streaming request waits for response headers, for example from a Claude apps gateway. It requires Claude Code v2.1.307 or later on the developer's machine. Bear in mind that a value below the gateway's longest time to first byte can make Claude Code abort and re-send healthy requests.